A physics graduate student keeps lab notes in Notion and wants a script to post both the analysis snippet he ran and the formula behind it, each displayed in its proper form.

Two block types cover this, per the Notion API reference in the notion-api skill of Anthropic's claude-tag-plugins repository. The `code` block takes `{rich_text, language, caption}`. Its `language` can be `bash`, `python`, `javascript`, `json`, `sql`, `plain text` or one of about 60 more. The `equation` block takes only `{expression}`, written in KaTeX.

```json
[
  {"type": "code", "code": {"rich_text": [{"text": {"content": "print(m * c**2)"}}], "language": "python"}},
  {"type": "equation", "equation": {"expression": "e=mc^2"}}
]
```

He sends these as the `children` array of `PATCH /blocks/{id}/children`. The program text goes in `rich_text`, while the formula goes directly in `expression`.